Three days before launch, Tomás was filling in the admin settings for his publishing company's Claude Enterprise rollout and reached the question of how long conversations stay around. He was tempted to type in a number that felt reasonable and move on.

That number is the retention window, the length of time conversation content is kept before deletion, and in Claude Enterprise it applies to the whole organization. It should come from the data-governance policy the company already has for this class of content, not from one administrator's instinct. Tomás should find that policy, involve whoever owns it, and get the number approved before he sets it. Left at the default, content is kept indefinitely until the organization or its members delete it. The shortest custom window is 30 days, and the setting has no zero-retention option.